Tomás, a computer science student, has just finished installing Claude Code on his laptop. In the same terminal window he types `claude` and gets `claude: command not found`. He assumes the install failed and is about to run it again.

Reinstalling is unnecessary. The Claude Code installer already added `claude` to his PATH, the list of directories a shell searches for commands, but the shell that was open during the install has not picked up the change yet. He can open a new terminal, or reload his shell configuration in the current one:

```bash
source ~/.zshrc
```

If his configuration lives in `~/.bashrc`, the command is:

```bash
source ~/.bashrc
```

His roommate, who installed Claude Code on Windows and sees the same symptom, fixes it by closing PowerShell and reopening it.